A retail chain's learning manager built a saved routine in Claude for planning a new hire's first week. Dozens of colleagues now want it, and picking them out one at a time has become tedious.

What she built is a skill, a saved set of instructions for one task, and Claude offers a wider route than sharing with specific people: publishing the skill to the organization. Three conditions apply. The organization must be on a Claude Team or Enterprise plan, skill sharing must not be off for the organization, and the admin must allow publishing.

Her company is on Enterprise with skill sharing on, so the remaining question is for her admin. If the admin allows it, she publishes the skill to the organization. If not, she can still share it with particular colleagues.